**Q: Our helper library hardcodes 1,024 tokens as "the" prompt caching threshold for Claude. That's universal, isn't it?**

A: It isn't. The minimum cacheable prompt length is set per model, and 1,024 tokens covers only Claude Opus 4.8, Claude Opus 4.1, Claude Sonnet 5 and Claude Sonnet 4.6. Some models need more:

- **2,048 tokens:** Claude Mythos Preview and Claude Opus 4.7
- **4,096 tokens:** Claude Opus 4.6, Claude Opus 4.5 and Claude Haiku 4.5

Others, such as Claude Opus 5.6, need only 512. Replace the constant with a per-model lookup. While you do, note that Claude Opus 4.1 is retired and Claude Opus 4.5 is deprecated on the Claude API and other Anthropic-operated platforms. Amazon Bedrock and Claude Models on Google Cloud (Google managed) follow their own retirement schedules.